The `retry-after` header tells a client how long to wait after a `429` response from the Admin API `desktop_config` endpoint, which manages the Claude Desktop Enterprise Admin Console configuration. Its value is a number of seconds. Retry the request once that many seconds have passed. The `429` itself comes from the limit of 100 requests per minute that Admin API requests share within an organization.